In a Slack channel fed by automated alerts, not every post deserves a reply. Claude stays silent on recovery notices and feed chatter, gathers repeats, twins and storms into a single thread, and flags alerts that are flapping or stale without ever clearing them itself. Alerts carrying real signal are investigated in their own threads. Anthropic's claude-tag-oncall plugin calls this sorting of monitoring channels alerts monitoring, and it lives inside the `incident-investigate` skill.